Luis maintains an invoicing service that asks Claude Opus 5.6 for data in a fixed shape. Now and then a response doesn't fit, and his code has no second attempt. He has been reading through every schema by hand to find the weak spots.

Asking for output that matches a schema is called structured output, and Claude Code's `/claude-api` skill has a command that looks for trouble with it. Claude Code 2.1.359 (January 5, 2027) improved `/claude-api prompt-audit` to find schemas and missing retries that cause structured output problems on Opus 5.6 and Sonnet 5.6.

In a Claude Code session in his project, Luis runs:

```
/claude-api prompt-audit
```

The audit looks for both of his concerns: schemas that cause problems on those two models, and places where a retry is missing.